A new hire at a board game crowdfunding site has to write field mappings for the company's log tool and asks what a first-time security sign-off looks like as data.

In the Activity Feed of Claude's Compliance API, it is an `org_security_control_attestation_updated` activity. This one shows a person recording an attestation (a value for a control on the Security posture page) of Accepted risk:

```json
{
  "id": "activity_01Hq7ZtYc4Vb2NmKx8RsPd3W",
  "type": "org_security_control_attestation_updated",
  "created_at": "2026-10-20T15:04:00.220114Z",
  "organization_id": "org_01JuY4bkwkH1x4PodBJaWmh2",
  "organization_uuid": "91012d09-e48b-438e-a489-1bebfd8fa6f9",
  "actor": {
    "type": "user_actor",
    "email_address": "priya@example.com",
    "user_id": "user_01WxYzAbCdEfGhJkMnPqRsTu",
    "ip_address": "192.0.2.34",
    "user_agent": "Mozilla/5.0..."
  },
  "control": "directory_sync_enabled",
  "action": "attested",
  "status": "accepted_risk"
}
```

The `user_actor` carries `email_address`, `user_id`, `ip_address` and `user_agent`. No `previous_status` key appears, since that field is absent when `action` is `attested`. No `review_date` key appears either; it is absent for a save with no end date. The mappings still need both fields as optional, because other activities include them.